# `--push-outcome-on-release`

`--push-outcome-on-release` is a flag for Claude Code self-hosted runners, the processes that execute cloud sessions on your own infrastructure (public beta on Team and Enterprise plans). Set it on every runner in the environment, and a resumed session starts from the commits that Claude pushed to the session's branch. The flag has limits, so review those that concern resumed sessions losing unpushed work. If the runners sit behind a self-hosted Agent Proxy, check the proxy's Git and GitHub limits before you set the flag.